**Is the `env` block in Claude Code's settings a good place for my API credentials and our telemetry bearer token?**

Use the dedicated helper settings for those instead. Anything in `env` sits in the settings file as plain text, and it is handed to every subprocess Claude Code starts, so each command that runs from your session receives it.

Claude Code has a separate setting for each of your two cases. For API credentials, use `apiKeyHelper`. For a bearer token that authenticates OTLP (OpenTelemetry Protocol) exports and rotates over time, use `otelHeadersHelper`.